**What are `event_start` and `event_delta` in Claude Managed Agents? A colleague sees them on her session stream and I never get any.**

They are event deltas, and they're opt-in, so she has most likely turned them on. Support was added to Claude Managed Agents session event streams on June 30, 2026. You request them by including the `event_deltas[]` query parameter when you open the stream at this endpoint:

```
GET /v1/sessions/{session_id}/events/stream
```

With that parameter set, `event_start` and `event_delta` events previewed the text of an agent message while it was being generated. They were a preview only: the complete message still followed afterward as an `agent.message` event.